**`maxTurns` and `max_turns`**

`maxTurns` (TypeScript) and `max_turns` (Python) are the two spellings of the Claude Agent SDK option that sets the maximum number of turns. In TypeScript it belongs in the `options` object passed to `query()`; in Python it is a keyword argument of `ClaudeAgentOptions`. It can be set alongside `plugins`, the option that loads local plugin directories, as in these snippets that use a value of 3.

```typescript
options: {
  plugins: [{ type: "local", path: "./my-plugin" }],
  maxTurns: 3
}
```

```python
options = ClaudeAgentOptions(
    plugins=[{"type": "local", "path": "./my-plugin"}],
    max_turns=3,
)
```